A bike shop owner wants Claude to read supplier invoices and pull out part numbers. Her first move was to open the price list and circle the cheapest model, without asking how many mistakes she could live with.

That question comes first. When choosing a Claude model with an eval (test cases with expected answers, run on every candidate), she sets an accuracy floor: the share of cases a model has to get right before she would ship it. The floor is settled before looking at what any model costs.

It works like buying a ladder. She would measure the wall before comparing prices, since a ladder that's too short is useless however cheap it is. A Claude model that scores below her floor isn't a candidate. Among the models that clear it, she picks the one with the lowest cost per completed task.